**I loaded a dashboard by hand, connected my automation afterward, and Claude's console read shows no errors. So the page loaded cleanly, right?**

That result doesn't prove it. With the browser use tool (`browser_toolset_20260801`) on the Claude API, the optional members `read_console` and `read_network` have entries only from the moment your browser automation attached to the tab. Anything the dashboard logged or requested during the manual load happened before that point and was never captured, so a script error from the initial load wouldn't appear. The same holds for network requests: an empty `read_network` result on a tab that was already open doesn't mean the tab had no traffic. Read an empty result as "nothing new recorded while attached," not as a history of the tab.